A tester checking an advisor workflow wants to know exactly what each helper is told before it queries a firm system. In the `/pre-meeting` skill of Anthropic's Claude for Financial Advisors plugin, every `source-extract` subagent dispatch carries five things: the household identity, the one system to query, the tool names found for that system, the field schema for that data source, and the review window, or a plain statement that the source reads current state and has none. The subagent returns a filled schema block.

Tool names go over in full and complete, never as a guessed prefix or a shortened list, because a read calls only the system tools named to it, exactly as named. A question put to a system's own assistant counts as a read of that system.